**We want a typewriter effect in our chat UI on top of Claude Managed Agents. Will `agent.message` events give us the text bit by bit?**

`agent.message` won't do that. In a Claude Managed Agents session (beta), these events are buffered: each one is emitted only after the model request that produced it has completed. Your UI therefore gets the response text once that request is done, not while the model is still writing it.

For the typewriter effect you need a different mechanism, previewing responses with event deltas, which lets you render text during generation. If showing finished messages is enough, handling `agent.message` alone covers it.